**Q: Weird one: the `name` in my `mcp_servers` array is clean now, yet an older conversation still fails with `mcp_server_name_invalid` on Claude Opus 5.6. What else is it looking at?**

Check the history you resend. On Claude Opus 5.6 and Claude Sonnet 5.6, the beta MCP connector's name check also covers `mcp_tool_use` blocks, the content blocks recording Claude's MCP tool calls, when you pass them back. Each carries a `server_name`:

```json
{
  "type": "mcp_tool_use",
  "id": "mcptoolu_014Q35RayjACSWkSj4X2yov1",
  "name": "echo",
  "server_name": "example-mcp",
  "input": { "param1": "value1", "param2": "value2" }
}
```

An invalid name there, such as `localhost:8080`, triggers the 400 too. Read the error's message, which spells out the limits a name must satisfy. The migration guides for those two models explain how to rename a server in a running conversation.